**A complete `notifications/message` example**

`notifications/message` is the Model Context Protocol (MCP) method for a log message sent from server to client, and it is deprecated as of protocol version 2026-07-28. The message below logs a failed database connection. Its `level` is `"error"`, its `logger` is `"database"`, and its `data` object reports `"Connection failed"` together with the host `localhost` and port `5432`.

```json
{
  "jsonrpc": "2.0",
  "method": "notifications/message",
  "params": {
    "level": "error",
    "logger": "database",
    "data": {
      "error": "Connection failed",
      "details": {
        "host": "localhost",
        "port": 5432
      }
    }
  }
}
```